**My research bot writes a plan, then follows it even when the first search shows the plan was wrong. Does Claude have something for this?**

Yes, it's called interleaved thinking: reasoning that Claude does between tool calls. Once a tool returns, a model such as Claude Opus 5.6 can think about what came back before making the next call or giving its answer. Each step then rests on the latest result, so the agent can rework its plan around what the search found instead of executing the opening plan to the end.

The feature belongs to adaptive thinking. It's on by default in the Messages API and always on in Managed Agents. Claude Opus 4.5 and Claude Haiku 4.5 are the exception: they interleave only with the deprecated extended thinking plus a beta.